**Q: I'm reading through how Anthropic's Small Business plugin handles contract review over Gmail. My understanding is that once I've picked the right email, Claude loads the whole thread and finds the attachment in it. Is that correct?**

Yes. After you confirm which email holds the contract, the plugin's contract-review skill directs Claude to call `get_thread`, a tool of the Gmail MCP connector, to fetch the full thread. Claude is then to locate the attachment within that thread and read it. This step comes after two earlier ones in the skill's gmail-fetch.md reference file: `search_threads` finds candidate emails with contract attachments, and you confirm which one is meant before any download happens.